**I assumed I'd have to loop over my chunks and call `generate_embedding` once per chunk in the "Building with the Claude API" course. Is that right?**

A loop isn't needed. By the RAG (retrieval-augmented generation) implementation lesson of that Claude Academy course, the `generate_embedding` helper has been updated to take either a single string or a list of strings. Step 2 therefore embeds every chunk in one Python call:

```python
embeddings = generate_embedding(chunks)
```

`chunks` is the list of document sections produced by the course's `chunk_by_section` function, and `embeddings` holds their numeric representations. Accepting a list makes the helper more efficient for batch processing. The single-string form still matters, since the course uses it later to embed a user's question.